**Q: How does crm-autopilot decide a deal has gone quiet, and will it hand me a huge list of them?**

In standing mode, the scheduled sweep of the crm-autopilot skill in Anthropic's small-business plugin, a deal counts as quiet under either of two conditions: it has had no activity in 14 or more days, or its close date has passed and it is still open. Claude is told to rank these deals by what's at stake, using value first and then how long the deal has been silent. The skill's guide explains the ranking this way: "An owner will act on three quiet deals and ignore a list of twenty." A high-value deal therefore ranks above a smaller one that has been silent longer.